Pasting tokens into chat messages for a teammate to load is how a translation agency's small team has handled secrets so far. For the link between Claude and their private glossary MCP (Model Context Protocol) server, the lead developer wants nothing copied by hand.

MCP tunnels on Claude Platform (research preview, access by request) offer programmatic access for this. The setup component, a binary that runs beside the tunnel containers, authenticates to the Tunnels API through Workload Identity Federation. It fetches the tunnel token, generates a CA (certificate authority) and server certificate locally, and registers the CA. No long-lived secret is copied manually.

The prerequisite is a federation rule with the `workspace:manage_tunnels` scope. In the Helm chart this is called Managed mode, `setup.enabled: true`, and it is the default. The deploy guides label it "With programmatic access" or call it the programmatic flow.